**Q: I was thinking I'd switch on the camera and mic as soon as the SDK is initialized, so they're already running when the user gets into the Zoom session. That's fine for an Android Video SDK app, right?**

That runs against the order set out by the Zoom plugin for Claude, which is in the `partner-built` folder of Anthropic's `knowledge-work-plugins` repository. Step 4 of its Android Lifecycle Workflow says, "Start local camera/mic only after successful join." The condition is a successful join, so an initialized SDK or a join attempt still in progress isn't enough. The page's flowchart follows the same order, placing "Start local media" after both "Join session" and "Bind event listeners".